Consider an app in which users upload a photo of a whiteboard and ask for a written summary. That flow needs a model that accepts images alongside text and answers in words, and Claude Sonnet 5.6 does this. A feature that expects a generated picture in the response falls outside the model's range, since text is the only output type of Sonnet 5.6.